**We're filling in an observability checklist for a .NET service that calls Claude. Logs and traces: what does Anthropic's SDK give us for each?**

The two are handled differently in the Anthropic C# SDK.

Logs are yours to add, because the SDK has no logging option. To log requests, write a middleware with `Handler.Create()` and set it in `Handlers` when you create the client.

Traces come from the SDK through OpenTelemetry, after your application opts in. Add the SDK's sources to your OpenTelemetry tracer provider with this call:

```csharp
AddSource("com.anthropic.sdk.csharp*")
```

Keep the trailing asterisk as written. With the sources added, the SDK emits one span for each request that it sends. On your checklist, logging is a middleware that you write, and tracing is one `AddSource` registration plus the setup that sends spans to your observability platform.